Suppose the same job is delivered twice while an operator's custom policy program is still making up its mind. Could the second run throw away the sandbox the first is starting a worker in? In the claude-quickstarts NVIDIA OpenShell demo, `on-work.sh` guards against this: while a policy hook (the program set in `ON_WORK_HOOK`) decides, it holds one lock per session, taken with `flock` under `ON_WORK_LOCK_DIR`. A redelivered work item therefore cannot replace a sandbox in which another run is starting a worker.

Three further variables accompany a hook. `SANDBOX_BASE_URL` is the API as the sandbox reaches it and defaults to `ANTHROPIC_BASE_URL`. `SANDBOX_MAX_IDLE` defaults to `60s`. `SANDBOX_APP_LABEL` defaults to `shs-openshell`.